A plant manager uploads a procedures binder saying first shift starts at one time, then tells Claude it starts at another. The binder was never updated after the schedule changed.

Under the `onboarding` skill of the Claude for Manufacturing plugin, the user's answer wins over the document. The skill tells Claude to name the contradiction once, along with the file it came from. The purpose is that a stale document gets found, so the manager learns which file is out of date while the setup uses what she said.

Had she brought no documents at all, setup would still run. With nothing to hand, the skill skips Step 2, the bulk document drop, and asks the questions of every later step directly.